In a Claude API request body, `billing_policy` with `bill_to` set to `"user_profile"` tells Linked billing (beta) to charge the linked customer:

```json
{"type": "billing_policy", "bill_to": "user_profile"}
```

It needs two headers alongside it: the beta header `user-profiles-billing-2026-10-01`, and `anthropic-user-profile-id` naming the user profile that holds this customer's connection. The API either bills that customer or refuses the request, and it never falls back to billing you, the operator. Naming another linked customer's profile is not refused: that customer's organization gets the charge, without any error.